**Withdrawing one plugin from a marketplace**

To take a plugin such as `old-reports` out of use in Claude Desktop on 3P, an administrator can hide it and have the app stop loading it for people who already have it. This takes a marketplace entry set to `"by_plugin"` and devices running 20.3155.0 or later, since older versions disregard the entry and hold on to their plugins. The level that does it is `"not_available"`:

```json
"plugins": { "old-reports": "not_available", "*": "available" }
```